**Why git traffic from Claude Tag isn't judged by the usual allow layers**

An admin who is working out how a git operation or a call to the GitHub API leaves a Claude Tag sandbox won't find the answer in domain entries, in a credential's allowed websites, or in the environment's network access setting. Agent Proxy checks those three layers for other destinations, but in Anthropic-hosted environments this traffic never passes through them. It is routed to a different component, a separate GitHub proxy.